Personal Finance in Claude, like the rest of Claude, carries no ads and makes no sponsored recommendations. The feature, which answers questions from a user's connected bank and card accounts, also has no credit cards, loans, or savings accounts of its own to offer. Anthropic says this is so that money questions get a straight answer.